`/summarize` is a command in the VideoDB plugin for Claude that summarizes or analyzes a video. After a YouTube link, URL or m- id, it accepts one of five listed options: key points, chapters, action items, "scene by scene" or "editing breakdown".

```
/videodb:summarize <YouTube link, URL or m- id> [key points | chapters | action items | "scene by scene" | "editing breakdown"]
```

The plugin's marketplace listing says that summaries come from VideoDB's hosted AI models.